**How `issue_refund` decides between `failed` and `completed` (Python)**

`issue_refund(refund_id: str) -> dict[str, str]` is the Python function behind a refund tool in a Claude API agent with async tools. It consults `approved_refunds`, a set that the approval system fills and that the conversation can't write to. An ID missing from the set yields `"failed"`; a listed ID yields `"completed"`.

```python
approved_refunds: set[str] = set()


def issue_refund(refund_id: str) -> dict[str, str]:
    if refund_id not in approved_refunds:
        return {
            "status": "failed",
            "content": f"Refund {refund_id} has no approval on record. Nothing was paid.",
        }
    # Payment code goes here.
    return {"status": "completed", "content": f"Refund {refund_id} is paid."}
```

The agent loop places both returned fields in the call's `tool_result` block.